**Waiting 15 minutes in the same session doesn't reconnect a plugin's MCP server**

*Q: Claude Code told me `Skipping connection (recent failure cached; retries automatically in 15 min, or edit the plugin config to retry now)`. I left the session open for half an hour and still have no tools. Shouldn't it have retried?*

Not within that session. When Claude Code skips a plugin's stdio MCP server because a connection failed recently, the session carries on without that server's tools, and the end of the 15 minutes doesn't trigger another try there.

The automatic retry comes when you start a new session or a new `claude -p` run 15 minutes or more after the most recent failed connection. To retry in your open interactive session, run `/mcp`, select the server, and select **Reconnect**.